A developer running a recipe-suggestion app on the Claude API checks the month's spending by hand every few days, worried that a runaway script could cost far more than planned. The Claude Console can enforce a ceiling instead. Besides the monthly spend cap that comes with the Start, Build, or Scale usage tier, an organization can set its own lower monthly spend limit.

1. Open Spend limits in the Claude Console at `platform.claude.com/spending/spend-limits`.
2. Find the organization's **Monthly spend limit** and click **Adjust limit** or **Set limit** beside it.
3. Type the new value.

The number cannot be higher than the cap of the organization's current tier. On the Start tier, whose cap is $500 USD a month, the recipe developer could enter $200 but could not enter $600.